To find out what is driving revenue, a business can split its sales by customer or by product. To see how it compares with others, it can measure its results against similar businesses in its own industry and region. Both analyses are available in Claude through the Intuit QuickBooks Plugin, according to the plugin's listing on claude.com.